Whether a Claude Managed Agents agent gets web access depends on its job description. A job whose description calls for the web justifies turning access on, while a general-purpose or open-ended job does not, and access remains off. The control is the `enabled` flag on the agent toolset's `web_fetch` and `web_search` tools, which the Anthropic Go SDK names `Enabled`.